# Design note: confining script files with a PreToolUse hook in the Claude Agent SDK

**Context.** The TypeScript Hello World demo for the Claude Agent SDK gives its agent a working directory named `agent` and requires that every `.js` or `.ts` file it writes go into `custom_scripts`. Both folders are created during setup, along with the environment variable that holds the Anthropic API key:

```bash
export ANTHROPIC_API_KEY="your-api-key"
mkdir -p agent/custom_scripts
```

**Mechanism.** The rule is enforced by a hook. Hooks let a developer step in on a tool call before it executes, in order to control or modify it, and the demo registers one under `PreToolUse`.

**Which tools are checked.** The demo describes five groups of tools: file operations (`Read`, `Write`, `Edit`, `MultiEdit`, `NotebookEdit`), search (`Glob`, `Grep`, `WebSearch`), execution (`Bash`, `Task`), utilities (`TodoWrite`, `WebFetch`, `BashOutput`, `KillBash`) and planning (`ExitPlanMode`). The hook's `matcher` string names three tools from the first group, separated by `|`.

```typescript
hooks: {
  PreToolUse: [
    {
      matcher: "Write|Edit|MultiEdit",
      hooks: [
        async (input: any): Promise<HookJSONOutput> => {
          // Validation logic
          // Return { continue: true } to allow
          // Return { decision: 'block', stopReason: '...', continue: false } to deny
        }
      ]
    }
  ]
}
```

**Outcomes.** The function is async and resolves to a `HookJSONOutput`. There are two answers to give. Returning `{ continue: true }` lets the call proceed, which is the right response for a script headed to `custom_scripts`. Returning `{ decision: 'block', stopReason: '...', continue: false }` denies the call, which is the response for a `.js` or `.ts` file aimed anywhere else.